**What's an ID starting with `acen_`?**

*Found `acen_01HXYZABCDEFGH` in our logs. No idea what it points to.*

That value is the `id` of a Claude Academy enrollment. Claude Academy, at academy.claude.com, is where Anthropic hosts its courses on using Claude. An enrollment is the record for one member in one course, so a member taking three courses has three of them. The Admin API returns each as an object that begins like this:

```json
{
  "type": "academy_enrollment",
  "id": "acen_01HXYZABCDEFGH"
}
```

The full object also identifies the member and the course. Something in your stack is likely calling the Admin API's enrollments endpoint, which only Claude Enterprise organizations can use, and only those without HIPAA readiness enabled.